A spare Arm-based Linux server sits idle at a community radio station, and the developer of its playlist system would like to run the Claude connection there. Expecting x86-only containers, the developer has started reading about emulation layers.

Emulation is unnecessary if the server is 64-bit Arm. In release 3.0.0 of the Claude Enterprise MCP tunnel stack, published on December 15, 2026, both images were built for two platforms, `linux/amd64` and `linux/arm64`. That applied to `tunnel-gateway` `v1.0.0`, the proxy image that also ran the setup component, and to `tunnel-client` `v0.4.9`, the tunnel client image.

The spare server qualifies as `linux/arm64`, and an x86-64 Linux machine would qualify as `linux/amd64`; those were the two platforms listed for the release. For one Linux host, Docker Compose is the deployment route, while Helm is for Kubernetes.